**Q: With auto-resume on, I assumed `max_tokens` capped the whole answer and `usage` showed only the last request. My numbers don't fit. What am I missing?**

Both assumptions are reversed. With `betaAutoResumeMiddleware` in the Anthropic TypeScript SDK, a turn that stops early is finished by further requests. `max_tokens` and `timeout` apply to each of those requests separately, not to the turn as a whole. The `usage` object, on the other hand, is the total for the turn.

One exception affects `usage`. When more than one model served the turn, `usage` covers only the last model. Read `usage.iterations` in that case, because it covers all of the models.